**SEP-2596's uniform twelve-month floor**

SEP-2596, created on 2026-04-17 as the Model Context Protocol's feature lifecycle and deprecation policy, applies one deprecation floor to every Active feature: twelve months as the minimum between deprecation and removal. It defines no maturity tiers, so less mature features get the same window as established ones. Whether MCP should adopt an Experimental tier with a shorter or zero window was left for a follow-up SEP. Separately from maturity, the floor can be shortened for a security risk through a SEP.